Patent searches run long. An agent for an engineering firm calls a lookup tool hundreds of times per job, and it depends on a platform feature that edits the conversation's context as the session grows. The firm wants to move it from Claude Sonnet 5.5 to Claude Opus 5.6.

That feature is context editing, and it adds a step to the migration: check that the agent saves tool results. The developer runs a long search on `claude-opus-5-6` in a development environment and confirms that what the lookups returned is actually being saved.

The step applies to agents using context editing that come from Claude Opus 5.5, 5, 4.8, 4.7, 4.6, 4.5 or 4.1, or from Claude Sonnet 5.5 or Claude Sonnet 5. Claude Sonnet 5.6 is the one starting model in the checklist that doesn't carry it.